**Q: Does the reference merchant MCP server in anthropics/commerce-agents handle just one store?**

Yes. The reference merchant-mcp-server acts for one store and one operator. You set the store with the environment variable `MERCHANT_MCP_MERCHANT_ID` and the operator with `MERCHANT_MCP_OPERATOR`. The operator value is what the ledger stamps on every change, so all changes made through one running reference server carry the same operator. The server's README describes a different design for production: derive both the merchant and the operator from the authenticated request, and build a `MerchantSessionContext` per connection from them. Neither value is ever a tool argument.